**An old quote that search can't find**

Beatriz, a purchasing officer, asks Claude to find a vendor quote from four years ago. She remembers the email clearly, but Claude finds only recent messages from that vendor.

The message's location is the likely cause. Email search in the Microsoft 365 connector covers each user's primary mailbox, including its Archive folder, and any shared mailboxes the user can access. It doesn't cover the Online Archive mailbox, also called the In-Place Archive, which is a separate mailbox. Messages that a retention policy has moved there won't appear in results.

The two archives are easy to confuse. An email in the Archive folder of Beatriz's primary mailbox is searchable through Claude. One that sits in the Online Archive is not, so she has to look for it outside the connector.